When a Lead Maintainer of the Model Context Protocol (MCP) departs while others still hold that role, the choice of replacement falls to those who remain, by majority vote if more than one is left, and they keep governing the project in the meantime. The trigger is written notice from the person leaving or, where notice is impossible, a determination by the remaining Lead Maintainer(s) or Core Maintainers that the person cannot carry on. These rules form the succession process of SEP-2148, the MCP Contributor Ladder created on 2026-01-15.